**Q: I've added a couple of resources to `mcp_server.py`. How can I check that they work?**

Try them in the MCP Inspector, a tool with a web interface that you can use to test the resources on a Model Context Protocol (MCP) server. Start your Python server with this command:

```
uv run mcp dev mcp_server.py
```

Then navigate to the web interface. Your resources, meaning the read-only data your server exposes at URIs such as `docs://documents`, are listed there. Click one to test it, and the Inspector shows the exact response structure that your server returns for it.